**Q: Our eval questions come from a public benchmark whose answers are posted online. The sandbox is clean, and the Claude API agent only has web search. Safe?**

No. A model under test that has search can reach ground truth (the eval's expected answers) when it is on the open web, so your answer key is within reach even with an empty sandbox. The open web is one leak route among several. The others are files in the sandbox, a checked-out repo, leftover commit history, and a grader prompt that the model can see. The web route applies when the model has search, which yours does. The fix must be structural, leaving the agent no path to the answers. Telling it "don't look" in the prompt is not a defence.